**`.claude/skills/` in the Claude Code GitHub Action**

A repository's `.claude/skills/` directory holds skills that the Claude Code GitHub Action can run. Two things are needed in the workflow. First, an `actions/checkout` step has to come before the `anthropics/claude-code-action` step, because checkout makes the skill files available on the runner. Second, the `prompt` input is set to `/skill-name`, with the skill's own name after the slash.

```yaml
steps:
  - uses: actions/checkout@v6
    with:
      fetch-depth: 1
  - uses: anthropics/claude-code-action@v1
    with:
      anthropic_api_key: ${{ secrets.ANTHROPIC_API_KEY }}
      prompt: "/skill-name"
```